Before an application changes any file on Claude's behalf, it verifies that the requested `path` stays inside a fixed project root, because the model wrote that path and it cannot be trusted. Once the check passes, the remaining inputs depend on the operation. `file_text` comes with `create`, `old_str` and `new_str` come with `str_replace`, and `insert_line` and `insert_text` come with `insert`. The operation itself is named in `tool_use.input.command` of `text_editor_20250728`, the Claude API's text editor tool.

```json
{"command": "str_replace", "path": "app.py", "old_str": "debug = True", "new_str": "debug = False"}
```